Retrying on a different Claude model is one response to a classifier refusal. For a product built on Claude Fable 5, Anthropic's legacy Fable model, this means that a refused request can get a second attempt from another model in the Claude family. Claude Platform exposes this retry behavior through a parameter named `fallbacks`.